Working with a Snowflake data warehouse in natural language, rather than by writing complex queries, was the use of Claude Code that one Ramp engineer found particularly interesting. He also reported that the tool had reached product, design and data teams as well as engineering at Ramp, a financial operations platform. That engineer, quoted in Anthropic's customer story, was Zack Field.